Four hardcoded values keep one workflow of Anthropic's archived riv2025-long-horizon-coding-agent-demo from working in a new deployment. The region `us-east-1` is fixed in the top-level `env.AWS_REGION` and again in the `--region` flag passed to `invoke_agent.py`. A runtime ID sits in the top-level `env.AGENTCORE_AGENT_ID`. Finally, the same call's `--agent-arn` flag spells out a full ARN with the region and a literal account number, even though the agent ID in it is already parameterized through the env block. LEARNINGS.md tags all four "[must fix]" in its audit of `agent-builder.yml`.